# How to send a test span to a telemetry destination with curl (Claude API, beta)

These steps check a telemetry destination through the beta Test a Telemetry Destination endpoint of the Claude API, calling `api.anthropic.com` directly.

1. Put the destination's ID in `DESTINATION_ID`. It fills the `destination_id` path parameter, and it starts with `tdst_`.
2. Put your API key in `ANTHROPIC_API_KEY`.
3. Send a POST with an empty body:

```bash
curl https://api.anthropic.com/v1/organizations/telemetry_destinations/$DESTINATION_ID/test \
    -X POST \
    -H 'Content-Length: 0' \
    -H 'anthropic-version: 2026-10-21' \
    -H "Authorization: Bearer $ANTHROPIC_API_KEY"
```

The command carries no payload, and `Content-Length: 0` declares the empty body. Two request headers are optional for this endpoint: `anthropic-version`, which is a string and is set to `2026-10-21` above, and `anthropic-beta`, which is an array of AnthropicBeta values.

4. Read the body and do not stop at the status line. The Claude API answers 200 both when the destination accepted the span with a 2xx status and when it did not. The outcome is in `result.type`, which is either `success` or `failure`. When the test passes, the returned `BetaTelemetryDestinationTestResponse` object reads:

```json
{
  "result": {
    "type": "success"
  },
  "type": "telemetry_destination_test"
}
```

5. To run the command again for the same destination, let 10 seconds pass first. A repeat that arrives earlier may be answered with status 429 instead of a test result.